Samsara MCP, the Claude marketplace plugin that connects Claude to Samsara fleet data, has users sign in with their Samsara account using OAuth. Access then follows the user's Samsara role-based permissions, meaning the permissions attached to their role in Samsara. The listing states the result directly: "Claude only sees what you can already see in the Samsara dashboard."